**Key scope for a bot that sets up a group per project? Claude Enterprise.**

Give its Enterprise Admin API key the `write:rbac_groups` scope. With that scope, the Admin API lets the bot create groups, rename them, delete them, and add or remove their members. If the bot also lists groups or reads their membership, those `GET` requests need `read:rbac_groups` (a read-only `read:org_audit` key can call them too).

One kind of group stays out of reach whatever the scope. Groups provisioned by your identity provider are marked `source_type: "scim"`, and the identity provider owns both their name and their membership. Have the bot skip those groups, and make changes to them in the identity provider.